Answering your own tools while ignoring the ones Anthropic runs takes a single condition in the Anthropic Python SDK. Server calls in a Claude API response have the type `server_tool_use` and need no reply from you, whereas client calls need a `tool_result` that quotes their `id`. Given a `response` from `client.messages.create`:

```python
tool_results = [
    {
        "type": "tool_result",
        "tool_use_id": block.id,
        "content": "Linux demo-host 6.8.0-52-generic x86_64 GNU/Linux",  # your tool's output
    }
    for block in response.content
    if block.type == "tool_use"
]
```

The selection is done by `block.type == "tool_use"`.